An e-commerce catalog team sees new agent sessions fail with a 400 while sessions started earlier keep working. The lead agent's own tool list looks fine. One cause to check in Claude Managed Agents (beta) is a custom tool whose name starts with `ant__`. A new session is refused with a 400 if such a tool is on the session's agent (after any overrides), on an agent in its roster of delegates, or on an agent in `workflows.predefined_agents`, the list used by dynamic workflow runs. Existing sessions go on, which matches the symptom. The team should inspect all three places, including any overrides applied at session creation. An offending agent is fixed by renaming or removing the tool with `agents.update()`; such an agent accepts only an update that sends `tools` with no `ant__` name.